**Q: We're moving to Slack Enterprise Grid next month. Can I script linking the Grid and setting our org-wide Slack defaults with the Claude Tag API?**

No, both steps happen in claude.ai. The Claude Tag API (beta, Claude Enterprise organizations only) manages Claude Tag in Slack, but some tasks stay out of it. The Slack-level ones include:

- Connecting a Slack workspace or an Enterprise Grid.
- Disconnecting a Slack workspace or an Enterprise Grid.
- Changing your organization's Slack defaults, which are on the **Slack** page in Claude Tag settings.

For your migration plan, schedule someone to make these changes in claude.ai, including disconnecting any workspace you leave behind. A key with `write:claude_tag` doesn't change this, because these tasks aren't part of the API.